Who decides where a prompt cache marker goes, the developer or the platform? The Claude Go SDK supports both. To pick the spot by hand, mark a specific block, such as the last block of the system prompt:

```go
System: []anthropic.TextBlockParam{{Text: longSystemPrompt, CacheControl: anthropic.NewCacheControlEphemeralParam()}},
```

To have the marker auto-placed on the last cacheable block instead, set it on the Claude API request as a whole. The field is named `CacheControl` in both places: on the block, and at the top level of `MessageNewParams`.